Tomás, a freelance mobile developer, has already reserved a phone on Kobiton and wants it taken through a sign-up flow without writing a script first. He would rather describe the goal in a sentence. The drive-automation-session skill in the Kobiton Testing plugin for Claude drives an already-reserved Kobiton device from a natural-language intent, meaning a plain description of what should happen. It opens an automation Appium session directly against the Kobiton WebDriver hub and then runs an observe-decide-act loop: it looks at the device, chooses what to do and performs the action, then repeats. The condition matters for Tomás: the skill works on a device that is already reserved, so his existing reservation is what it starts from.